Finance asks Elena, an engineering administrator, to make sure the old bill stops growing now that her developers use Claude Code through Claude Enterprise. She is tempted to clear out the old Claude Console member list right away.

Removing migrated developers from the Console org, or rotating their keys, is the right step, but only after the migration is validated. Members should stay until Enterprise access is confirmed to work, because there is no automated rollback.

Removal revokes a developer's Console login tokens and disables their Claude Code workspace key, which stops further Console billing from interactive use. It does not reach everything: API keys that a developer created in other Console workspaces are not disabled by removal. Elena needs to review those keys and disable them separately.